`resumption_request_changed` is returned by Resumable Messages, a Claude API beta feature, when a resuming request alters the blocks that Claude sees and its resumption token came from a stop at `max_tokens` or at the server timeout. A field such as `thinking.block_binding` can have that effect. The field is among those that may change on resuming, yet a new value is rejected for such a token if it leaves Claude with different blocks.